Certain values in the Enterprise Admin Console's hosted configuration for Claude Desktop on third-party (3P) deployments cannot be changed by writing the key. Anthropic derives them from settings that the organization already has, such as the organization's name or its built-in browser settings, and does so on every configuration download by an app. A value entered for one of these keys is without effect. They are identified by the words "Set automatically", shown when hovering over the "Admin Console" badge.